The `what-if-the-stress-tester-built-this` skill, part of the Claude marketplace plugin "What If the Stress-Tester Built This" by Lex from SigmaStudioz, has a description that says when to load it. The time to do so is before enabling automatic payment retries, repeated sends or similar feedback loops. This fits the skill's stated use, which is pre-launch review of changes that can repeat an irreversible action during an outage.